`quickdesign cost` is the QuickDesign CLI command for checking the price of a Topaz upscale, and `quickdesign video models` supplies the model's live details. The QuickDesign skill in the claude-plugins-community repository shows the cost command twice, once plain and once with `--fps60` added for the 60fps price. Its third command pipes the model list through `jq` to keep only the entry whose slug is `topaz-video-upscale`.

```bash
quickdesign cost topaz-video-upscale -d 24 -r 4k
quickdesign cost topaz-video-upscale -d 24 -r 4k --fps60
quickdesign video models | jq '.data[] | select(.slug=="topaz-video-upscale")'
```